Bad upload calls to a Claude connector must be rejected before the tool runs, and a developer verifies each case from a fresh first call. A request with a missing or invented token gets `401`. A first call whose declared capabilities lack `upload` gets `-32021`. If the file was never sent, or its size differs, the MCP server returns `isError: true`. Changing an argument, switching users, or altering a letter of `requestState` (in the middle, or 10 places from either end) produces `-32602`. These checks cover the experimental `io.modelcontextprotocol/files` extension.